**Q: Do tools for Claude on Vertex AI have to be a special class or a separate service? I assumed I'd need to subclass something.**

No subclass is involved. A tool function for Claude is a plain Python function, and it gets executed when Claude determines that it needs extra information to complete a task. Suppose a user asks "What time is it?" Claude would call your date/time tool to get the current time. That tool can be this small:

```python
from datetime import datetime

def get_current_datetime(date_format="%Y-%m-%d %H:%M:%S"):
    if not date_format:
        raise ValueError("date_format cannot be empty")
    return datetime.now().strftime(date_format)
```

The remaining work is to create a JSON schema that describes the function to Claude and to integrate it into your chat system.